**The `export-data` command**

`/claude-for-msft-365-install:export-data` is a slash command in the `claude-for-msft-365-install` plugin, which deploys Claude for M365 (the Claude Office add-ins) through third-party platforms. It makes a read-only copy of a user's data before a device is rebuilt. The copy includes four kinds of data: chat history, skills, connector registrations and settings.